**Is there one URL template that works for every gateway format?**

There isn't. On a self-hosted Claude Managed Agents server, the shape of `inference.gateway.url` follows `inference.gateway.format`:

| Format | URL rule |
| --- | --- |
| `bedrock-invoke` | `https://`, includes `{model}`, ends in `/invoke` |
| `vertex-raw-predict` | Ends in `/{model}:rawPredict` |
| `anthropic-messages` | The whole Messages route URL, no `{model}` |

`{model}` is the spot where the model ID goes. A Bedrock-style gateway might use `"https://llm-gateway.example.com/v1/model/{model}/invoke"`, while a gateway that accepts Claude API requests might use `"https://llm-gateway.example.com/v1/messages"`. Whenever you change the format, rewrite the URL to match its rule.